**Q: We call Claude directly through the Claude API and also have a Google Cloud deployment. Which models can run the SDK's browser and computer toolsets on those two?**

Both get the same 14 models. The browser and computer use toolsets in the Python and TypeScript SDKs are in beta, through the Messages API, for:

- Claude Fable 5.2, Fable 5.1, Fable 5
- Claude Mythos 5.2, Mythos 5.1, Mythos 5
- Claude Opus 5.6, Opus 5.5, Opus 5, Opus 4.8
- Claude Sonnet 5.6, Sonnet 5.5, Sonnet 5
- Claude Haiku 5.5

It doesn't matter whether your Claude Models on Google Cloud setup is Anthropic managed or Google managed, since the list covers both. Microsoft Foundry (hosted on Anthropic) shares it too. Amazon Bedrock, Claude Platform on AWS, and Microsoft Foundry (hosted on Azure) each support fewer models.